"Let's see the numbers first and then decide what counts as good enough," says the lead on a survey-response coding tool that calls Claude. The team is about to run the last eval of a cheaper model, prompt and effort combination.

An eval-driven cost-reduction search requires the opposite order. That last run is the joint confirm of the full (model, prompt, effort) configuration, and its three adoption gates are registered before it fires:

1. **Quality band:** the held-out score stays within a named band of the incumbent, the configuration being replaced.
2. **Cost margin:** the candidate is strictly cheaper beyond a registered margin, at the stated pricing basis.
3. **Mechanism:** the predicted cause shows in the measurements, such as fewer tool calls after removing duplicate lookups.

All three must pass. A cost tie with the right mechanism is a rejection, and so is a cost win with the wrong one.